**Q: Oops, I spotted a typo in my prompt after submitting a Claude message batch. How do I edit it?**

You can't. In the Message Batches API a submitted batch cannot be modified. The fix is to cancel it and submit a new batch with the corrected requests. With the Anthropic Python SDK, cancellation looks like this:

```python
import anthropic

client = anthropic.Anthropic()

message_batch = client.messages.batches.cancel(
    "msgbatch_01HkcTjaV5uDC8jWR4ZsDV8d",
)
print(message_batch)
```

Cancellation might not take effect right away. The batch's `processing_status` first shows `canceling` and later `ended`, and the canceled batch may hold partial results for requests that were processed before the cancellation.